**Q: New here. Once I've installed the Microsoft Dataverse plugin, what do I type first, and will I have to repeat the setup every time?**

After installing the Microsoft Dataverse plugin, prompt your agent with "Connect to Dataverse". That phrase starts a setup that runs one time, so you will not need to repeat it. The setup does three things: it installs the Dataverse CLI (the command-line tool for Dataverse), manages authentication, and registers the MCP server. Once the connection is in place, the plugin's listing in the Claude plugin marketplace says you describe your goals in plain English and let the coding agent handle the rest.